**I believe the Slack "Is this a problem?" triage in Claude for Legal belongs to the privacy plugin. Do I have that right?**

No, that triage is part of `product-legal`, which also adds launch review against house risk calibration, a marketing claims check and feature risk assessment.

The `privacy-legal` plugin has a different kind of triage, which sorts a matter into PIA, DPIA or proceed. Beyond that, it adds PIA generation, DPA review as controller or processor, and DSAR response. Its policy monitor watches for drift between policy and practice.